**Q: We already have the Compliance API running for Claude chat. Now our engineers want Claude Code and ops wants Cowork. Do I need to build separate integrations for those?**

No. Both run on your organization's existing Compliance Access Key and settings, so there is nothing extra to integrate.

The Compliance API, Claude's record of conversation content, extends to both products, and this coverage is generally available for Enterprise customers. Cowork is covered through Claude, Claude Desktop, and Claude Mobile. Claude Code is covered through the CLI and Claude Desktop. Check those lists against how your teams plan to use each product.